Priya is working through Anthropic's Agent SDK workshop repository (anthropics/agent-sdk-workshop) and wants her main agent to hand some work to a helper that checks recipes for unit mistakes. She has read through the helpers that ship with the workshop, and none of them does that job. She isn't sure where a new one should live.

Such helpers are sub-agents: specialists that the main agent delegates to. The workshop keeps them in one shared library, the Python file `02-breakouts/_shared/subagent_library.py`. It starts out with six specialists, and it is also the place to define another when those six leave a gap. Priya opens that file and writes her recipe checker there, next to the existing six.